CloudTrail lookups for Claude Platform on AWS need the ID that CloudTrail indexes, which is the AWS request ID and not Anthropic's secondary `request-id`. To capture it, use the SDK's raw-response accessor for reading headers, for example `with_raw_response` in the Anthropic Python SDK. The header to read is `x-amzn-requestid`, the primary of the two IDs that each response includes.